Two requests land on the developer of a landscaping-estimate tool in the same week. The product lead wants consumption per agent run, and the finance lead wants to know whose account the runs fall under.

For Claude Managed Agents (beta), each question has its own API. The Usage and Cost Analytics API answers the first: group by `session_id` for a per-session view, or by `agent_id` for a per-agent view.

The second question goes to the usage report of the legacy Usage and Cost API, where session usage also appears. Grouping that report by `account_id` shows the member who started sessions in the Claude Console or with a personal key scoped to a single workspace. Grouping by `service_account_id` shows the Anthropic-managed `svac_...` account that covers sessions started with a workspace key or by a deployment.